Which credential lets you see when Anthropic personnel viewed your data? Outside Claude Platform on AWS, which uses AWS request signing, you need a key with the ability to read the Activity Feed. Two key types qualify: an Admin API key or a Compliance Access Key. Set up the Compliance API, create one of them, and use it to pull the events of type `anthropic_access`. Those events are the records that Access Transparency produces on Claude Platform.